**No Go toolchain? Other ways to get the worker CLI**

A host without Go 1.26.11 or later can still get the command-line tool whose prebuilt worker serves Claude Managed Agents self-hosted sandboxes (beta):

```bash
# macOS, Linux or WSL
curl -fsSL https://platform.claude.com/install/ant.sh | sh

# macOS with Homebrew
brew install anthropics/tap/ant
```

With a recent enough Go, `go install github.com/anthropics/anthropic-cli/v2/cmd/ant@latest` compiles it into `$(go env GOPATH)/bin`, a directory that has to be on `PATH`. Whichever route you take, the tool is the `ant` CLI, and `ant --version` confirms the installation.